# Decision guide: which compliance activity type records the change?

The Compliance API feed (GET `/v1/compliance/activities`) has several activity types that report a change, and the right value for the `activity_types[]` filter depends on what was changed.

| What happened | Activity type | Field that identifies the subject |
|---|---|---|
| Tags changed on a Claude Code routine | `ccr_routine_tags_updated` | `scheduled_task_id` ("trig_01HX...") |
| Tags changed on a Claude Code session | `ccr_session_tags_updated` | `session_id` ("cse_01HX...") |
| Settings changed on a Claude Code session | `ccr_session_updated` | `session_id` |
| A user changed a conversation's settings | `claude_chat_settings_updated` | `claude_chat_id` ("claude_chat_01HX...") |
| Claude's Slack app joined a public channel | `ccr_slack_channel_joined` | `slack_channel_id` ("C01ABC...") and `slack_team_id` |

**Routine or session?** A routine is also called a scheduled task in the apps, which matches its field name, `scheduled_task_id`. A session is a single coding interaction with Claude. For either one, the tags activity means that a value was set or changed for some tag keys, or removed for others.

**Session settings or session tags?** Choose `ccr_session_updated` to learn that a session's settings were updated and which fields the update included. Its optional `updated_fields` array holds names such as "add_tags" and "remove_tags". Choose `ccr_session_tags_updated` when the question concerns particular tag keys.

**Coding session or conversation?** A settings change on a conversation is recorded as `claude_chat_settings_updated` and is keyed by `claude_chat_id`, whereas a Claude Code session is keyed by `session_id`.

**Which Slack joins?** `ccr_slack_channel_joined` describes a join to a public channel made at an organization administrator's request.